A real estate agent recorded herself posting a listing so an assistant could repeat the job. Then the website was redesigned and the Submit button moved, and she fears the recording is now useless.

In the demonstration pattern that Anthropic uses in Claude in Chrome as "Teach Mode," playback isn't strict replay. Anthropic's May 13, 2026 guide to computer and browser use, which covers Opus 4.6, Sonnet 4.6, Haiku 4.5 and Opus 4.7, explains that Claude receives the full demonstration as context: the recorded actions, screenshots and optional voice narration. Claude uses it as a guide while reasoning about the live environment.

If a button has moved or a menu has been reorganized, Claude can find the equivalent element in the current UI rather than blindly clicking at the recorded coordinates.